**Q: I'm writing a parser before I have access. What does the Claude Academy enrollments response look like?**

The Claude API's beta List Academy Enrollments endpoint, `GET /v1/organizations/academy/enrollments`, returns a `data` array of `BetaAcademyEnrollment` objects plus a `next_page` pagination token. Every enrollment has nine fields: `type` (`"academy_enrollment"`), `id`, `actor`, `badge_issued_at`, `course_id`, `course_title`, `created_at`, `status` and `updated_at`.

```json
{
  "data": [
    {
      "id": "acen_01HXYZABCDEFGH",
      "actor": {
        "email_address": "user@example.com",
        "type": "user_actor",
        "user_id": "user_01WxYzAbCdEfGhJkMnPqRsTu"
      },
      "badge_issued_at": "2026-12-08T18:04:10Z",
      "course_id": "acco_tk9do23ky8ac",
      "course_title": "Claude Code 101",
      "created_at": "2026-12-03T16:20:00Z",
      "status": {
        "type": "enrolled"
      },
      "type": "academy_enrollment",
      "updated_at": "2026-12-08T18:04:10Z"
    }
  ],
  "next_page": "next_page"
}
```

Allow null for `badge_issued_at`, `course_title` and `next_page`. Access is limited to Claude Enterprise organizations without HIPAA readiness enabled.